**`modelCatalogUrl` in Claude Desktop on 3P**

`modelCatalogUrl` ("Model catalog URL") is a string managed-configuration key for Claude Desktop on 3P (third-party), available since version 2.110.0 and not available in the Admin Console. It makes the app get Anthropic's model catalog from a mirror inside your network instead of `downloads.claude.ai`. The mirror must hold two Anthropic files unchanged: `https://downloads.claude.ai/model-catalog/v1/catalog.json` and its signature file. The app looks for the signature at the configured URL with `.raw-sig.json` added to the path.

```json
{"modelCatalogUrl": "https://mirror.example.com/catalog.json"}
```